**Q: My understanding is that once a skill is available, the whole folder sits in Claude's context all the time. Is that right?**

No. Anthropic's skill-creator skill, in the `anthropics/claude-plugins-official` repository, describes a three-level loading system called progressive disclosure. Only the first level, the metadata made up of the name and description (about 100 words), is always in context.

The second level is the body of `SKILL.md`, which enters context whenever the skill triggers and is ideally under 500 lines. The third level is bundled resources, which load as needed and are unlimited in size; scripts can execute without being loaded at all. The skill-creator guide calls these counts approximate and says a skill can go longer if needed.